Companies with multiple identity providers are not limited to a single one when administering Claude from their parent organization, the entity that represents them across Claude Enterprise and Claude Platform organizations. Connecting more than one identity provider is supported by the feature Anthropic calls centralized management, which it announced as a beta on November 5, 2026.